The identity request is a fixed sentence that `ask-caisey.md`, in the Claude for Financial Advisors plugin, places at the end of an opening question about a household sent to CAISey, CAIS's assistant. Claude uses it word for word: "Please name the household you are answering about, and if more than one household matches, list them instead of answering." A follow-up question ends with a shorter form only: "Please name the household you are answering about."